People drop in and out of a virtual coworking room all day, and its builder wants the grid of faces to keep up as members arrive and leave.

Two events in the Zoom Video SDK for Web cover this, as shown in the Zoom plugin's video-sdk/web skill from Anthropic's knowledge-work-plugins repository. When `user-added` fires, a new participant has joined; the app calls `client.getAllUser()` and renders videos for the users whose `bVideoOn === true`, meaning their video is on. When `user-removed` fires, a participant has left, and the app cleans up that person's video element with `stream.detachVideo()`, reading the ID from the first payload entry.

```javascript
client.on('user-added', (payload) => {
  const users = client.getAllUser();
  // Render videos for users with bVideoOn === true
});

client.on('user-removed', (payload) => {
  stream.detachVideo(payload[0].userId);
});
```